Raising `effort` or adding a line to the system prompt are the two ways to get more interleaved thinking from Claude. Interleaved thinking is reasoning that happens between tool calls, and it is part of adaptive thinking, so the model determines when a result needs more thought. A model with adaptive thinking, such as Claude Opus 5.6, often skips thinking when the next call is obvious. Either adjustment applies when Claude moves on from tool results too fast.